**I sent a limit increase request. Who answers, and can I send another?**

*So I clicked Send request on the Request higher limits form for Claude Models on Google Cloud (Anthropic managed), then realized ten minutes later that I'd forgotten a model. Can I just resubmit? Also, where should I watch for the reply?*

You'll need to wait before using the form again. An organization can send one request every 24 hours, and that allowance belongs to the organization, so a colleague's submission would fall under it too.

Anthropic Support reviews what you sent and replies to the address you typed into the form's **Contact email** field, so watch that inbox. Apart from the Claude Console form, any organization can also contact its Anthropic account representative or sales about higher limits.